# Migration plan: taking an EFS product from the Claude API to Amazon Bedrock

A writing-assistant company, approved by Anthropic to offer Enterprise Frontier Safeguards (EFS), serves customers on the Claude API and is considering Amazon Bedrock (bedrock-runtime). EFS lets a company's eligible customers use supported Claude models while their safety data sits in a bucket that the company or the customer holds. Offering it to customers is in beta.

**What stays the same.** The Messages API carries EFS customer traffic on both platforms. No other API is listed for the feature on any platform that supports it, and its status is beta on all of them.

**What shrinks.** Among 5.x models, the Claude API supports ten:

- Claude Fable 5.2, 5.1 and 5
- Claude Opus 5.6, 5.5 and 5
- Claude Sonnet 5.6, 5.5 and 5
- Claude Haiku 5.5

Claude Models on Google Cloud (Anthropic managed) supports those same ten. Amazon Bedrock (bedrock-runtime) keeps only the first bullet. Its EFS list has no Opus, Sonnet or Haiku model, and neither does the list for Claude Models on Google Cloud (Google managed).

**Effect on the product.** The drafting feature runs on Claude Fable 5.1, which Bedrock supports. The grammar feature runs on Claude Haiku 5.5, which Bedrock doesn't list for EFS. That feature could switch to Claude Fable 5.2, 5.1 or 5, stay on the Claude API, or be evaluated on Claude Platform on AWS, where support is given as "All models".

**First action.** Begin with the setup steps for Amazon Bedrock, titled "Offer Enterprise Frontier Safeguards on Amazon Bedrock". They cover applying for EFS and setting it up on that platform.